Claude Managed Agents is a beta feature of Claude Platform in which a developer creates a persisted agent configuration and then starts sessions that reference it. Because the feature is in beta, its API requests need beta headers. The Anthropic SDKs set those required headers automatically on Managed Agents calls, so SDK code that creates an agent or starts a session does not have to name a header itself.